**Q: A colleague told me Insira's Cortellis connector for Claude is only a question-and-answer tool and won't help us keep up when regulations change. We've used regulatory databases for years, and change tracking matters to us. Is she correct?**

No. Tracking regulatory changes is one of the three activities that the Claude marketplace listing for Cortellis Regulatory Intelligence names. The other two are accessing subscribed and licensed content and navigating complex guidances. The listing says users can do all three directly within Claude. Note the wording on access: the content it refers to is "subscribed and licensed content". Your colleague is right that the connector, also called the Cortellis Regulatory MCP, handles natural language questions, but its stated uses go further than that.